# Decision guide: does this gateway change need a new image?

In the Claude apps gateway Terraform module for AWS ECS Fargate (`examples/gateway/aws/terraform` in `anthropics/claude-code`), Terraform creates the ECR repository but does not build the container image. The config file `gateway.yaml` is baked into that image, which decides how each kind of change ships.

**A new gateway version.** Rerun the docker build and push under a new tag, then bump `image_tag`.

**An edit to `gateway.yaml`.** Do the same. A config edit reaches the container only through a rebuilt image. The old tag cannot be reused, because ECR tags here are immutable (and scanned on push), which prevents a deployed tag from being silently re-pointed at different bytes.

**A rotation of secrets only.** No rebuild is needed. The task definition stamps a hash of the managed secret values, so the rotation rolls the service.

**Keeping Bedrock traffic off the public path.** Create a `bedrock-runtime` interface VPC endpoint and point the upstream's `base_url` at it; `gateway.yaml.example` is the reference. Since this edits the gateway config, it ships as a rebuild. The identity provider (IdP) still needs internet egress afterward.

**A mismatch in `public_url`.** After deployment, `public_url` has to match the host aliased to the load balancer, and `<public_url>/oauth/callback` has to be registered on the Okta OIDC web app. Correcting `public_url` is a config edit and takes a new tag.

For production, the module's README recommends that push rights on the repository belong to the CI or image-promotion pipeline rather than to operator credentials.